Three sentences have sat in the review prompt of a pet-adoption website for a long time: "don't nitpick," "be conservative," and "only report high-severity issues." The team added them to quiet a chatty earlier model and is about to reuse the prompt unchanged on Claude Sonnet 5.

Those phrases are a pitfall in code-review prompts for Claude Sonnet 5. The model might follow them more faithfully than earlier models did. It can investigate to the same depth yet turn fewer of those investigations into reported findings, especially for lower-severity bugs, such as a shelter's opening hours rendered in the wrong order.

If the team wants such bugs surfaced, it should drop the three sentences. One replacement asks Claude Sonnet 5 to report every issue, including uncertain and low-severity ones, with a confidence level and estimated severity attached. Another states a concrete reporting threshold in place of vague cautions.